**`list_custom_skills(client)`**

`list_custom_skills` is a Python helper from the Claude Cookbook notebook "Building Custom Skills for Claude". Given an Anthropic SDK `client`, it returns entries describing the custom skills in the workspace, meaning the expertise packages you have uploaded for Claude. Each entry carries `skill_id`, `display_name`, `latest_version_id` and `created_at`. The notebook reads these keys to print a skill inventory report.

```python
all_skills = list_custom_skills(client)
for skill in all_skills:
    print(skill["display_name"])
    print(f"ID: {skill['skill_id']}")
    print(f"Version: {skill['latest_version_id']}")
    print(f"Created: {skill['created_at']}")
```